A whole claude.ai conversation arrives in one response when a Claude Enterprise integration asks the Compliance API for a chat's messages without setting a page size. A very long chat can be read in pages instead, and each response reports `has_more`, `first_id` and `last_id`. The request parameters that do this paging on the Get chat messages endpoint (`GET /v1/compliance/apps/chats/{chat_id}/messages`) are `limit`, `after_id` and `before_id`; omitting `limit` is what yields everything at once.